Section 10.4 of a protocol drafted by the clinical-trial-protocol skill (in Anthropic's anthropics/healthcare repository) covers consent for future research on stored specimens and data. The skill's guidance treats this consent as optional. It is collected either in a separate section of the informed consent form (ICF) or on a separate consent form. A participant may consent to the study itself and still decline future use, and declining has no impact on that person's participation in the study.